**`max_iterations` in launch-your-agent**

`max_iterations` is the iteration bound on an Outcome, the Claude Managed Agents primitive that pairs a task with a grading rubric. The launch-your-agent skill for Claude Code sets it to 3 by default:

`max_iterations: 3`

The skill raises the value toward 5–10 only when two things are both true: the task is genuinely hard to nail, and the run cost is acceptable. The maximum value is 20.